Priority Tier, under which an organization can hold a commitment on a Claude model, is missing from what Claude Haiku 5.5 supports. The gap matters to any organization with a Priority Tier commitment on Claude Haiku 4.5. That organization should work out its capacity for Claude Haiku 5.5 as a separate plan before switching, in addition to the model ID swap and the other Messages API code changes.